**`managedSourcesBehavior` on remote machines**

`managedSourcesBehavior` set to `"merge"` makes Claude Code apply every managed source on a remote machine used for Claude Desktop SSH sessions. It matters when you deliver server-managed settings or the machine has a mobile device management (MDM) policy for Claude Code, because by default Claude Code selects one managed source by rank and ignores most keys in lower-ranked ones.

```json
{
  "managedSourcesBehavior": "merge"
}
```

Put the key in the highest-ranked source that you deploy. If the machine has an MDM policy, set it there too, because a session can run without your server-managed settings.